# Three places to look when auditing Claude Managed Agents activity

Claude Managed Agents exposes a different record for memory writes, credential changes and sub-agent work. The feature inventory in Anthropic's launch-your-agent repository describes all three.

To learn what was written to a memory store, the persistent text collection shared across sessions, inspect its memory versions. Every write creates an immutable version with an ID prefixed `memver_…`, and versions can be listed, retrieved or redacted. Retention is 30 days, with recent versions always kept. A bad write is undone by re-writing the earlier `content`, since there is no restore endpoint. Supplying a `content_sha256` precondition adds optimistic concurrency to a write.

Credential events arrive as webhooks: `vault.archived/deleted` and `vault_credential.archived/deleted/refresh_failed`. When an OAuth refresh fails, `…/mcp_oauth_validate` reports `valid`, `invalid` or `unknown`. A fix by rotation may update the secret value and `display_name`, and also `injection_location` for environment-variable credentials, but structural fields stay locked. Because credentials are re-resolved periodically, both rotation and archival propagate to running sessions.

Sub-agent work in a multi-agent session, where a coordinator delegates to agents in separate threads, is visible at two levels. The session-level stream is the primary thread, and it is condensed to subagent starts, subagent ends and blocking events. A single thread's own stream is at `/v1/sessions/:id/threads/:tid/stream`. If that thread needs to be stopped, a `user.interrupt` event carrying its `session_thread_id` interrupts it.